The user profile IAM actions are the permissions that a calling principal needs to manage user profiles on Claude Platform on AWS. Calls go to that platform's base URL and use that platform's authentication, and the user profiles are created in your organization there. One caution applies after creation: the enforcement fields on Claude Platform on AWS don't always report a restriction or ban on an end customer's user profile.